**Sending a tenant name and a test label with every call**

Declan tests a multi-tenant MCP server. The gateway in front of it expects a tenant name at the HTTP level, and he also wants each request tagged so he can find his test run in the server's logs.

An MCP Inspector catalog entry, meaning one server's settings under `mcpServers`, has a field for each need. `headers` is a flat object of HTTP headers for an SSE or Streamable HTTP server. `metadata` is a default `_meta` object merged into every outgoing request, and its values may be any JSON.

```json
{
  "type": "http",
  "url": "https://api.example.com/mcp",
  "headers": { "X-Tenant": "acme" },
  "metadata": { "testRun": 42 }
}
```

Headers are saved in `mcp.json` exactly as written. Unlike OAuth client secrets and stdio `env:` values, they do not move to the Inspector's secret store, so a credential placed in a header stays in the file.